The `usage` fields in a Claude API response show that a cached prefix broke, but not where. Prompt cache reads can land only on positions where a previous request wrote a breakpoint (a `cache_control` caching point), so after a break `cache_read_input_tokens` collapses, often to zero. Localizing the exact point of divergence takes a payload diff or, on platforms that offer it, cache diagnostics.